Code Review credits were an offer Anthropic announced on October 15, 2026, when Code Review, the Claude Code feature that reviews pull requests, became generally available. Eligible Claude Enterprise organizations could claim at least $10,000 in these credits, with a claim deadline of January 15, 2027. Once claimed, the credits expire after 30 days. Anthropic noted that terms apply to the offer.